**Why a second round of edits disappears**

Mei's script alters the input of Claude Code tool calls every time it sees one. In auto mode, a call is refused with "a hook changed this call's input after auto mode reviewed it". Claude then sends the altered call itself, and Mei notices that her script's next edit has no effect.

This is how a `PreToolUse` hook, the handler that runs before a tool call, behaves on that retry. If Claude repeats the changed input exactly in its next response, the hook still runs, but any `updatedInput` it returns is dropped. What executes is the input the server reviewed.

The hook keeps its veto. To stop the repeated call, Mei returns `permissionDecision: "deny"` inside `hookSpecificOutput`. To send it to the permission prompt, she returns `"ask"`. That denial text appears in interactive terminal and VS Code sessions on a direct connection to the Anthropic API.